If approvers start skimming because too many contract issues reach them, the remedy is for the attorney to adjust the thresholds in the playbook. Holding back an escalation for that reason, by having Claude make a subjective judgment about a term it is unsure of, is ruled out. That instruction comes from escalation-flagger, a skill in the commercial-legal plugin of Anthropic's claude-for-legal repository, which treats skimming as an approver-experience problem.